**Q: Which Managed Agents error status means the session itself is ending, not just the current turn?**

That is `terminal`. When a `session.error` event in Managed Agents (beta, Claude API) has this `retry_status`, the session encountered a terminal error and will transition to the `terminated` state:

```json
"retry_status": { "type": "terminal" }
```

The other two values are less final. With `retrying`, the server is retrying automatically and the client should wait. With `exhausted`, the turn is dead but the client may send a new prompt. Read the status from the event's `error.retry_status`, and check `error.message` for a human-readable description of what went wrong.